**Q: Experienced with shell pipelines, newer to Claude Code. I pass `--json-schema` on every run, but now and then `structured_output` isn't in the response at all. Bug?**

That is expected behavior. `structured_output` is where `claude -p --output-format json --json-schema` puts schema-conforming data, and the field is left out when a run ends without valid structured output. One way this happens is that Claude declines the request.

Have your script test for the field before using it. With jq, the check can look like this:

```bash
claude -p "Extract function names from auth.py" \
  --output-format json \
  --json-schema '{"type":"object","properties":{"functions":{"type":"array","items":{"type":"string"}}},"required":["functions"]}' \
| jq 'if has("structured_output") then .structured_output else "no structured output" end'
```